A researcher may want to pitch and refine a new idea, evaluate a project's risks and feasibility, navigate a decision tree in an active project, or plan research strategically and choose a problem. These are the listed use cases of one skill in the Life Sciences Marketplace for Claude Code (anthropics/life-sciences). Its help extends across project ideation, risk assessment, troubleshooting stuck projects and strategic scientific planning, and its name is Scientific Problem Selection.